**`bundleResPath`, `appGroupId` and `replaykitBundleIdentifier`**

`bundleResPath`, `appGroupId` and `replaykitBundleIdentifier` are optional fields tied to iOS initialization in the Zoom Meeting SDK for React Native. The Zoom plugin for Claude, in Anthropic's knowledge-work-plugins repository, names all three in its troubleshooting guide under iOS-specific init issues. Its advice has two parts: use the fields only when they are needed, and make sure that any in use are correctly configured.